Following an old blog tutorial, a hobbyist builds a chat bot that answers rules questions for his board game club. He copies the model ID `claude-3-5-haiku-20241022` exactly, checks his key twice, and still gets a 404 `not_found_error` from the Messages API.

The tutorial's model is no longer available. That ID names Claude Haiku 3.5, which Anthropic deprecated on December 19, 2025 and retired on the Claude API on February 19, 2026. Between those dates the model still worked but was no longer recommended. Since retirement, requests to it fail.

For Claude Haiku 3.5, Anthropic recommends `claude-haiku-4-5-20251001` as the replacement. He changes the model ID to that value and tries the bot on the club's usual questions. The retirement date applies to Anthropic-operated platforms; partner-operated ones such as Amazon Bedrock set their own schedules.